Chainguard puts a human check on the output of its Mythos vulnerability hunting. Its Claude Marketplace listing states that a Chainguard engineer reviews and approves every fix and every report before it reaches a customer. The requirement covers both kinds of deliverable, and the company summarizes it with the heading "Human review on every fix."